**Every few days somebody has to tell Claude Tag again that reactivated accounts aren't signups for us. Can we make that stick?**

You can. A correction in a thread gets that thread's chart redrawn, but when a rule about counting should apply from now on, ask Claude Tag to remember it for the channel. Claude then saves it in channel memory, where it keeps corrections for that channel. In your case, reply with something like: reactivated accounts should not count as signups, and please remember this for the channel.